Gustavo maintains automation for a city bike-share operator. His Claude Managed Agents agent starts workflow runs, and he does not want the plan for a run to define new agents of its own.

Agents defined within a plan are inline agents. In the Anthropic Terraform provider, the `anthropic_beta_agent` resource controls them with `multiagent.multiagent_20261001.workflows.enabled.inline_agents`, which sets whether a run's plan can define inline agents. The default is enabled, so Gustavo disables it:

```terraform
multiagent = {
  multiagent_20261001 = {
    workflows = { enabled = { inline_agents = { disabled = {} } } }
  }
}
```

Months later a teammate deletes the `inline_agents` line, hoping to restore the default. That has no such effect, because removing the attribute from the configuration keeps the current value. Turning inline agents back on takes an explicit `inline_agents = { enabled = {} }`.